An answer could be longer than its reference, include code examples that the reference lacked, or skip a small detail, and still be scored correct in the end-to-end evaluation of the Claude Cookbook's retrieval augmented generation (RAG) guide from July 2, 2024. What mattered was that the core information matched and that nothing conflicted with the reference. For instance, an answer on specifying system prompts passed even though its code examples went beyond the reference text. This grading on substance was the behavior of the judge model, Claude 3.5 Sonnet, as it reviewed Claude 3 Haiku's answers in the recorded run.